A craft brewery is setting up a fresh server for an agent that tracks fermentation batches and should remember lessons from one brew to the next. The developer wants to know what the machine needs before the first job arrives.

Claude Managed Agents memory stores fit, and in a self-hosted environment (`config.type: "self_hosted"`) the SDK worker, `EnvironmentWorker` in Python, TypeScript or Go, copies them onto the host. The host must be POSIX, meaning Linux or macOS only, and a case-sensitive filesystem is recommended. Before starting the worker, create the parent directory and hand it to the worker's user:

```bash
sudo mkdir -p /mnt/memory && sudo chown "$USER" /mnt/memory
```

Stop there. The worker creates each store's subdirectory itself and refuses the work item if anything already exists at that path. Self-hosted memory stores are not available on Claude Platform on AWS or Claude Models on Google Cloud (Anthropic managed).